**Allow rules, PreToolUse hooks and auto mode versus network-path reads**

In Claude Code v2.1.292 and later, three mechanisms leave the permission prompt in place when a file-reading tool reads a network path (a Windows UNC path such as `\\server\share\file`, or a `/net` automount path on macOS and Linux):

- **Allow rules** don't pre-approve the read, including a whole-tool rule such as `Read`.
- **PreToolUse hooks** that return `"allow"` don't skip the prompt.
- **Auto mode** sends the prompt to you; its classifier, which reviews actions in that mode, doesn't decide this read.